Four `category` values of `claude_code.safety_event`, an OpenTelemetry event sent only by Claude Code v2.1.307 through v2.1.311 and not by v2.1.312 or later:

- `"safety_check"`: a built-in safety check, such as for Read, Edit, or Write outside the working directories. Detail is in `circuit_breaker`.
- `"static_analysis"`: how a Bash or Monitor command is written, such as one too complex to analyze.
- `"sandbox_override"`: the prompt to run a command outside the sandbox.
- `"other"`: a refusal that no other value describes.

The last three give their detail in `reason_code`.